**Q: I remember reading that Rakuten cut its feature delivery time by almost 80% with Claude Code. Is that number right?**

Yes. Anthropic's Rakuten case study reports a 79% reduction. Rakuten's engineering teams using Claude Code saw their average time to market for new features drop from 24 working days to 5 days. The figure is an average across new features rather than the result of a single project, and the starting point of 24 is counted in working days. Manoj Desai, Manager at Rakuten's AI Empowerment Section, credited the tool directly: "Our time to market has been significantly brought down because Claude Code gives us those super powers to make executions much, much faster."